# Worked example: three US assets in the ip-legal portfolio skill

Suppose a paralegal uses the portfolio skill from the `ip-legal` plugin in Anthropic's claude-for-legal repository to track three hypothetical assets. Each is entered with `/ip-legal:portfolio --add`, which walks through type, jurisdiction, number, dates, owner and business owner, and would capture a custom rule for a jurisdiction that isn't built in.

**Utility patent granted March 1, 2022.** By the skill's rules, maintenance fees fall 3.5, 7.5 and 11.5 years from grant: September 1 of 2025, 2029 and 2033. Each has a 6-month grace window with a surcharge, and afterwards revival by petition may be possible if the lapse was unintentional. These dates are reference only until confirmed with the USPTO.

**Design patent from an application filed in 2016.** The filing is on or after May 13, 2015, so the term is 15 years from grant. An earlier filing would give 14. No maintenance fees apply.

**Copyright in a work created in 1995.** The skill lists no maintenance for works created in 1978 or later. Pre-1978 works may have had renewal obligations, and an asset pre-dating 1964 is flagged for attorney review.

To look further ahead than the default 90 days, the paralegal runs:

```
/ip-legal:portfolio --report --days 180
```

Windows of 30, 60, 90 or 180 days are typical, and running the command with no arguments is equivalent to `--report`. Deadlines are grouped as lapsed/grace, due within window, upcoming, agent-managed or unknown. Claude's instructions put the work-product header first and the verification caveat last.

Once a fee is paid, `/ip-legal:portfolio --update` records it. That mode also syncs with the IP management system or changes an asset's status, and the skill has Claude enforce the consequential-action gate before marking a deadline `filed`.